**Where's the cron option? Claude Code Desktop's New scheduled task dialog only gives me four choices.**

That is expected for a local task. Once you turn on **Only on this computer** under **Advanced settings**, which makes the task run on your machine, the **Trigger** card lists just Hourly, Daily, Weekdays, and Weekly. Create the task with one of those presets first. On the task's detail page, click the pencil icon to open the **Edit** form, and switch the schedule to **Custom** (a cron expression) or **Manual** (no schedule). The Edit form offers all six schedule options. So does the full-page form, the page you get by selecting **Local** when a menu with **Local** and **Cloud** opens.